Marcus, a client-service coordinator, is hunting through a private-investments brief for a reference list of web links at the bottom and finds none. Briefs from the `/alts-brief` skill in Anthropic's Claude for Financial Advisors plugin are built without one. Each link that a platform read returned under `sources:` goes whole into that platform's entry in the Sources line, the line above the position table that names each platform read. The link follows the platform's status, whatever that status was. That entry is the brief's one place for the link, and the skill rules out a separate list under the table or anywhere else. A platform's disclaimer appears only as a link in the same entry, because the platform's terms change when it chooses and a copy could go out of date.